**How can I tell which part of Claude Code made a model request?**

*Q: I'd like to split model calls by main thread versus subagents, but `query_source` is missing from my spans. `response.has_tool_call` too.*

Both are gated by `ENABLE_BETA_TRACING_DETAILED`, so they appear on the `claude_code.llm_request` span only with detailed beta tracing. `query_source` names the subsystem that issued the request, such as `repl_main_thread` or a subagent name, and `response.has_tool_call` is `true` when the response contained tool-use blocks.

For your split, `query_source_safe` may be enough. It is a bounded form of `query_source` that Claude Code emits whether or not detailed beta tracing is active, with values such as `repl_main_thread` or `agent.builtin.general-purpose`. Each `:` becomes `.`, and agents that users named appear as `agent.custom`, so it won't distinguish one custom agent from another.